**Are the login tokens the Claude add-in for Office saves on my laptop encrypted? Who could read them?**

They are not encrypted by the add-in. Claude for M365 keeps its sign-in credentials in browser storage on the device, and what protects that browser copy is your operating system account.

In practice, someone using a standard account on the same machine cannot read it, while someone with an administrator account can. If the laptop uses disk encryption, that covers the device at rest, but the protection comes from the device and applies only where disk encryption is in use. So on a shared computer, the question to ask is who has administrator rights.